**Retired model on an agent version**

A retired model makes an agent version unusable for new sessions in Claude Managed Agents (beta): creating a session with that version returns a 400 error. This holds whether the retired model is the agent's main model or its advisor model, the second model it consults. Three steps resolve it. Update the agent. Resend the model settings you want to keep, such as `effort`, `speed`, or `inference_geo`, because a change of model resets those left out. If your code pins a version at session creation, pin the new version.